**Missing GitLab or Gerrit status in the Code tab**

When the Code tab in a third-party Claude Desktop deployment stops reading the status of Gerrit changes or GitLab merge requests while GitHub carries on as before, one setting fits that pattern. Version 4.23118.0, released 2026-11-05, extended `disableNonessentialServices` to cut off those GitLab and Gerrit status reads while leaving GitHub alone.